**I was going to give every downloaded transparency log tile the same one-week TTL in my verifier's local cache. Reasonable?**

That suits full tiles only. The Access Transparency transparency log (beta, Compliance API) sends a different header for each kind of tile:

| Tile | Behavior | `Cache-Control` |
| --- | --- | --- |
| Full | Immutable | `private, max-age=604800, immutable` |
| Partial (`.p/{width}`) | Superseded as the tree grows | `private, no-store` |

The 604800 seconds on full tiles equal your week. Partial tiles should not be stored at all, and once a tile fills, its earlier partial form can return `404`, at which point your client fetches the full tile. Hash tiles and entry bundles share these caching rules.